**Is a high or a low TTFT better, and is it purely down to how big the model is?**

Lower is better, and model size is only one of several influences. TTFT, or time to first token, is how long a language model such as Claude takes to generate the first token of its output after receiving a prompt. A lower value means the response can start sooner, which makes for a more seamless and engaging user experience. Four factors can influence it: the size of the model, hardware capabilities, network conditions, and the complexity of the prompt. If TTFT changes while your model stays the same, look at the other three.